How likely is a control failure to result in a misstatement, how large could that misstatement be, and does a compensating control mitigate the problem? These three questions apply when a control, through its design or its operation, leaves management or employees unable to prevent or detect misstatements on a timely basis while doing their normal assigned work. The audit-support skill in Anthropic's finance plugin, which assists with SOX compliance, classifies that condition as a deficiency.